To fetch the Microsoft Entra token that it will exchange with Anthropic, an Azure Functions app needs a local token endpoint. The platform provides one after the resource has a managed identity, and the same holds for App Service, Container Apps, VMs and VM Scale Sets. Either kind of identity works for Claude API federation. In the Azure portal, the resource's **Identity** page lets you attach a user-assigned identity or switch on **System assigned**.